**Scoring qualities that code cannot check**

Whether a diff is minimal, the code reads well or a PR description is good are matters of taste that programmatic checks miss. Whether tests pass or expected files exist is different, because code can verify those directly in the workspace. An eval of a Claude agent that acts on an environment should leave the verifiable properties to end-state checks. For the remaining taste dimensions alone, it adds a rubric or pairwise LLM judge as a further layer.